**Switching credentials mid-conversation**

An application that starts a conversation under one service account and sends the next turn under another will find that the Claude Messages API won't continue it through the `thread` field. The same happens across organizations, workspaces and users. The response is a 404 carrying `thread_not_found`. For message threads (beta), the safe practice is one API key and one workspace from create to last continue, or on Claude Platform on AWS one IAM role or user.